**When a session install asks for settings**

Wen built a Claude Code plugin that talks to her shop's inventory service. It declares options under `userConfig`, the values a user supplies for the plugin, including a service address. She expects to be asked for them, but she installs it inside a session and no dialog opens.

For `/plugin install <plugin>` in a session, or an install from the Discover tab in `/plugin`, the configuration dialog opens when an option meets three conditions: it is marked `required`, it has no `default` value, and it isn't set yet. Wen gave her address option a `default` and none of her other options are required, so nothing qualified.

To be prompted at install, she marks the option `required` and removes its `default`. To open the dialog later instead, she runs this in a session:

```text
/plugin configure my-plugin@my-marketplace
```